Cached conversation history can be lost in the Claude API even though the tool definitions and system prompt were never edited. Check whether the request introduced images where there had been none, or removed them all. Check also whether `disable_parallel_tool_use` or `tool_choice` differs from the previous request. Any one of these three changes invalidates the messages cache, which is the last level of the prompt cache, after `tools` and `system`.